Tomasz administers systems for a holding company with four subsidiaries. His whiteboard carries two unresolved questions about Claude Enterprise: whether the subsidiaries should share a single setup, and which teams should receive what.

Two consecutive parts of the Claude Academy course "Deploying Claude Enterprise with confidence: The five decisions that shape your rollout" have lesson titles that line up with that whiteboard. The Structure & Identity part contains "One organization or many" and "Your groups". The Access part follows it and contains "Surfaces each group gets" and "Connectors".

For the subsidiary question, Tomasz would open "One organization or many" under Structure & Identity. For the question of which teams receive what, he would take "Your groups" in that same part and then continue to "Surfaces each group gets" under Access. "Connectors" is the second and last Access lesson, just before the Governance part.